Sonnet advisors are unavailable once the task runs on Claude Opus 5, Opus 5.5, Opus 5.6 or a listed Claude Fable or Claude Mythos model. That limit in the Claude API's beta advisor tool holds for every Sonnet version. For the remaining executors, meaning the models that do the work and consult the advisor, a single Sonnet model is accepted across the board. Claude Haiku 4.5 and 5.5, Claude Opus 4.6, 4.7 and 4.8, and Claude Sonnet 4.6, 5, 5.5 and 5.6 all list Claude Sonnet 5.6 (`claude-sonnet-5-6`) as a supported advisor.